During a live sale, an auction house's lot-description writer on `claude-sonnet-5-6` logs an occasional 529 error, always on requests resent to a second model after a refusal. The request bodies look correct.

Those retries use fallback credit, the Claude Platform beta (`fallback-credit-2026-07-01`) in which a refusal's `fallback_credit_token` spares the retry from paying to cache the conversation twice. A 529 is how `strict` mode responds when redemption is unavailable. Under `best_effort` mode, the same condition produces no error: the retry is served and charged at the normal price.

The related `reason` in `usage.fallback_credit` is `temporarily_unavailable`, meaning that the token couldn't be checked. Nothing in the body needs editing. To redeem the token, the developer sends the same request again, and does so within the token's lifetime of 5 minutes from the refusal.